**Caching a constant book and a changing dialogue together**

A chat about a novel has one part that never changes, the book in the system message, and one part that grows, the exchange of questions and answers. To cover both, each Claude API request in the Claude Cookbook's multi-turn prompt caching example (August 14, 2024, model `claude-sonnet-4-5`) carried `"cache_control": {"type": "ephemeral"}` in two places. The marker on the system message stayed put from turn to turn, and the marker in the messages shifted to the newest user question. These two markers are the request's cache breakpoints.